Spam is how the Model Context Protocol (MCP) project classifies an overlong issue that an AI generated and no person edited. Suppose someone asks an agent to write up a problem, pastes the excessively wordy output into a new issue unchanged, and admits that AI wrote it. The admission changes nothing, and the poster can be banned, possibly permanently, from the `modelcontextprotocol` organization and its community spaces. This is one of four outright prohibitions in the MCP AI Contribution Policy.